**Where an agent hook can be attached in Claude Code**

An agent hook, which spawns a verifier with tool access, works on the twelve Claude Code events that also take `command`, `http`, `mcp_tool` and `prompt` hooks. Four carry tool names: `PreToolUse`, `PostToolUse`, `PostToolUseFailure` and `PostToolBatch`. Two concern prompts: `UserPromptSubmit` and `UserPromptExpansion`. Tasks account for `TaskCreated` and `TaskCompleted`, and stopping for `Stop` and `SubagentStop`. The last two with full five-type support are `PermissionDenied` and `TeammateIdle`.